**Q: Allowed values for `determination` and `confidence` on the claude-for-manufacturing supplier-caused flag?**

Both fields are required enums with three values each in version 2 of the supplier-caused flag contract, the payload that the `root-cause-capa` skill hands to `supplier-quote-request` in Anthropic's claude-for-manufacturing plugin. The `determination` field takes `supplier_caused`, `supplier_contributing` or `not_supplier_caused`, so it can record a supplier as the cause, as a contributor or as not the cause. The `confidence` field takes `high`, `medium` or `low`. The contract's worked example, an approved determination that was the leading candidate but not uncontested, sets them this way:

```yaml
determination: supplier_caused
confidence: medium
```